**Endpoint-specific beta headers**

Endpoint-specific beta headers are `anthropic-beta` values that certain beta APIs on the Claude API require on every request. Each value belongs to a particular set of endpoints:

| Beta header value | Endpoints |
| --- | --- |
| `managed-agents-2026-04-01` | `/v1/agents`, `/v1/sessions`, `/v1/environments` |
| `mcp-tunnels-2026-06-22` | `/v1/tunnels` |
| `agent-memory-2026-07-22` | `/v1/memory_stores` and sub-resources |

The three rows cover Claude Managed Agents, MCP tunnels and agent memory, in that order.